A greenhouse-automation vendor turned off the certificate step months ago, after the first Argo CD sync of the stack that connects Claude to its sensor tools. The on-call guide should now say when to turn it on again.

For a Claude Enterprise MCP tunnel stack on Argo CD with your own certificate authority (CA), four events call for another run of the setup component:

- You replace your own CA, at the sync that belongs to that replacement.
- The stack goes onto a new cluster.
- The Secret that the setup component created is lost.
- The tunnel ID or domain changes, at the sync that corrects a wrong one.

The procedure is the same for all four. Set `setup.skip: false` in the chart values, run one full sync, and then return the value to `true`.